**What makes Anthropic's quarterly board deck so hard to keep consistent, and where does Claude come in?**

Alice Fong of Anthropic's corporate finance and strategy team names two causes in her May 2026 article. The numbers keep getting refreshed up to the morning the deck goes out, and partners update their own slides simultaneously. Each change forces a recheck of the whole story: whether the commentary on slide 4 still reconciles with the figure on slide 17, for instance, or whether someone introduced a metric without defining it. Fong used to re-read the entire deck repeatedly to confirm this. She says Claude now "holds the integrity layer underneath the work," meaning those consistency checks, so her time goes to the narrative on top.